The **History** list on the detail page of a Claude Code cloud scheduled task gives access to its runs. Click a run and it opens as a full session, with a new session for each run. There you can see what Claude did, review changes, and create a pull request. Cloud scheduled tasks in Claude Code, formerly called routines, are in research preview.